**Q: My app needs sound and camera, so I'd guess the Zoom plugin's Windows Video SDK pattern turns both on in the join options. True?**

It does the opposite at join time. The Session Join Pattern in the Zoom plugin, from Anthropic's knowledge-work-plugins repository, joins with audio unconnected, mute set and local video off. Those options live on `context`, the `ZoomVideoSDKSessionContext` passed to `joinSession`. Audio and video begin later, inside the delegate's `onSessionJoin()` callback, through the helpers returned by the SDK pointer `g_sdk`. Each helper is checked for null before use.

```cpp
context.audioOption.connect = false;
context.audioOption.mute = true;
context.videoOption.localVideoOn = false;
```

```cpp
void onSessionJoin() override {
    IZoomVideoSDKAudioHelper* audioHelper = g_sdk->getAudioHelper();
    if (audioHelper) {
        audioHelper->startAudio();
    }
    IZoomVideoSDKVideoHelper* videoHelper = g_sdk->getVideoHelper();
    if (videoHelper) {
        videoHelper->startVideo();
    }
}
```